After running two review cycles by hand in a notebook, Sam, who leads a small backend team, starts copying cells into a new file so that the review can fire on a timer.

That copying is unnecessary. The Claude Cookbook's scheduled repository reviewer, built on the Claude Agent SDK for Python, ships the same runner beside the notebook as `scheduled_review.py`, the companion script to deploy when putting the reviewer on a schedule. Sam puts it on cron, where it gives greppable `VERDICT` and completion lines and a narrow `except ResultError` path that exits non-zero.

The script installs the same hook that denies reads outside the repository. It also adds a `disallowed_tools` rule blocking the Read tool on the service directory that holds the env and session files. Sam runs the scheduler himself, and the deployment steps should run under a user whose access is limited to what the review needs.